**Team and Enterprise plans compared: who manages Claude artifacts and what starts on**

Both Claude Team and Enterprise plans manage artifacts in Organization settings > Artifacts, but they differ in who can make changes and in what is on at the start.

On either plan, an Owner or Primary Owner can change organization settings. Enterprise plans add a third route, which is a custom role with the appropriate admin permissions.

The defaults diverge for templates, the starting points from which users create artifacts. Three of them share one schedule. Docs starts documents that a team reads, comments on and edits in place, with Claude keeping them current. Slides starts decks for presenting, which users can restyle with a design system and export to PowerPoint. Design arranges screens, flows and graphics as artboards that users edit by hand. A Team organization has all three on by default. In an Enterprise organization they turn on by default on October 15, 2026, and an admin who doesn't want one of them should turn it off before that date.

Claude Data's two beta features follow the same split between plans. Certified queries governs whether users can certify queries for Claude to reuse across the organization. Live sharing governs whether a dashboard can show results from the sharing editor's connection to colleagues without that connector. Team plans have both on by default, and Enterprise plans have both off by default. Each has its own setting under Data in Templates, and an admin sees those settings only while the Data template is on.